**Operating an interactive result without a mouse**

An accountant recovering from wrist surgery works entirely from the keyboard. In Cowork, Claude built her an interactive expense tracker, and she needs a way to move into it, use its controls and get back to the conversation.

The tracker is a live artifact, and Claude Desktop v18.19841.1 (2026-12-01) added keyboard access to live artifacts in Cowork. The sequence has three steps:

1. Press Tab until the artifact is reached.
2. Press Enter to go in.
3. Press F6 or Esc to come back.

In third-party deployments, where an organization deploys Claude Desktop with a third-party provider, the release extended the same keyboard access to designs and slide decks. For the accountant's tracker, Tab, Enter and then F6 or Esc cover the whole round trip.